# Support ticket: a Java application on EC2 finds no region for Claude Platform on AWS

**Reported problem.** "Our Python tool works on this EC2 host with `AWS_REGION` exported. The Java application beside it fails with an error about a missing region. Its Gradle file has these lines."

```kotlin
implementation("com.anthropic:anthropic-java:3.27.0")
implementation("com.anthropic:anthropic-java-aws:3.27.0")
```

**Reply.** Your dependencies are complete, since `AwsBackend` requires both artifacts. The difference is in how the two SDKs find a region.

Python's `AnthropicAWS` uses `aws_region` if you pass it, then `AWS_REGION`, then `AWS_DEFAULT_REGION`. Java's `AwsBackend` uses `.region()` if you set it, and it looks at the environment only when you call `AwsBackend.fromEnv()`. The `AWS_DEFAULT_REGION` step that every other SDK takes is not part of the Java behavior.

The error is expected when nothing is found. The platform client, which is in beta, handles SigV4 (AWS Signature Version 4) signing, builds the base URL from the region, and sends the `anthropic-workspace-id` header for you. The first two jobs depend on a region, and there is no built-in default to fall back on.

You have three ways forward:

1. Call `AwsBackend.fromEnv()`. It follows the default AWS Region provider chain, which also checks the AWS config file and EC2 instance metadata.
2. Set the region in code with `.region()`.
3. Remove the need for a region by authenticating with an API key and providing the base URL in the `ANTHROPIC_AWS_BASE_URL` environment variable. Both parts are necessary, and this route is unavailable if the application signs with SigV4.